The `compatibility` block of an MCPB v0.4 manifest gates installs of the bundled local MCP server. `claude_desktop` is a semver range, and the install is blocked if the host is older. `platforms` is an OS allowlist, a subset of `["darwin", "win32", "linux"]`. `runtimes` lists required runtime versions, such as `{"node": ">=20"}` or `{"python": ">=3.11"}`.

```json
"compatibility": {
  "claude_desktop": ">=1.0.0",
  "platforms": ["darwin", "win32", "linux"],
  "runtimes": { "node": ">=20" }
}
```